**Download Code Artifact Version Content**

Download Code Artifact Version Content is an endpoint in the Code section of Anthropic's Compliance API. It streams the content of one version of an Artifact as the response body. The body arrives in chunks, with no `Content-Length`. Its path takes two identifiers, `artifact_id` for the Artifact and `version_id` for the version.

```
GET /v1/compliance/apps/code/artifacts/{artifact_id}/versions/{version_id}
```